After a Monday meeting at a veterinary clinic, the practice manager, Owen, has a page of notes: two new jobs for the waiting-room renovation and one existing job that needs changing. He also wants to see what is already logged. The clinic records its to-do items in Zoho Projects, and he asks which of these steps Claude can handle.

Five MCP tools in the Zoho Projects plugin for Claude manage tasks, each one a named operation on Zoho Projects data. Owen's overview can come at two levels, with `getTasksByPortal` fetching by portal and `getTasksByProject` fetching by project. For a closer look at one item there is `getTaskDetails`. The two new jobs correspond to `createTask`, and the changed job to `updateTask`.

Those five make up the plugin's task tools, and none of them is named for deleting or trashing a task.